Professional Formatting is a quality standard for Task 2 (Financial Modeling) of the initiating-coverage skill in Anthropic's anthropics/financial-services repository. It lists six requirements for the Excel model: consistent blue/black/green color coding, clear headers and labels, proper borders and shading, named ranges for key cells, grouped rows for collapsibility, and clearly labeled units ($ thousands vs. $ millions). In this color scheme, blue text marks hardcoded inputs, black marks formulas and calculations, and green marks links to other sheets.